Threshold compaction has an identical model list on Claude Models on Google Cloud (Google managed) and on Microsoft Foundry (hosted on Anthropic). Both platforms provide it in beta via the Messages API for 17 models: three Claude Fable, three Claude Mythos, six Claude Opus, four Claude Sonnet and one Claude Haiku. The feature summarizes older context automatically inside an ordinary request once input tokens reach the trigger that the developer sets.